Hiro has finished his first deployment of a Salesforce app and is unsure what to tackle next. He also suspects that another add-on might suit a task he has coming up.

The Salesforce Development plugin for Claude Code offers the `/discover` command, which does one of three things. It shows ranked what's-next nudges across a six-stage journey, runs on-demand org feature detection, or finds an uninstalled plugin that matches a specific task. Hiro can use the nudges to choose a next step and the plugin search for his upcoming task.

When he has a candidate, the `/plugin-install` command is the way to act on it. It confirms and installs exactly one uninstalled plugin-catalog entry, or it records an explicit decline. If Hiro decides that he does not want the suggested plugin, the decline option records that choice.